When engineering leaders want to move agentic coding from a pilot to wider adoption, most of them still have one question at the top of their list: "how do we measure ROI?" (return on investment). A pilot, for its part, counts only when it delivers value and shows the art of the possible. Both claims come from Anthropic, in Chapter 04, "Measuring ROI", of its guide "Scaling agentic coding across your organization".